`claude plugin disable --all` changed its scope in Claude Code 2.1.353. The command leaves alone the built-in plugins that are on by default. If an earlier run turned one of them off, this command turns it back on, with `<name>` replaced by the plugin's name:

```bash
claude plugin enable cc-plugin-<name>@builtin
```